# Troubleshooting: a file is not where you expect in Claude Managed Agents

These entries cover file problems in Claude Managed Agents (beta) sessions that use the Files API. Code is for the Python SDK.

## The agent finds nothing at `/data.csv`

A mounted file's `mount_path` is rooted under the session's uploads directory in the sandbox. If the resource entry says `"mount_path": "/data.csv"`, the real location is `/mnt/session/uploads/data.csv`. Point the agent at that full path.

## The agent cannot tell which file is which

Leaving out `mount_path` is allowed, and the file is then placed at `/mnt/session/uploads/<file_id>`. Make sure the uploaded file has a descriptive name, which lets the agent identify it.

## The list call is not set up for session filtering

A session's files are listed with `GET /v1/files` filtered by `scope_id`, which takes the session ID. That filter requires the `managed-agents-2026-04-01` beta header, so use the beta client method and pass the header explicitly:

```python
files = client.beta.files.list(
    scope_id="sesn_abc123",
    betas=["managed-agents-2026-04-01"],
)
for file in files:
    print(file.id, file.filename)
```

## An output file is missing from the list

Confirm that the agent wrote it to `/mnt/session/outputs/`, the directory whose files become available through the Files API. Timing is the next suspect. Outputs show up shortly after the agent finishes writing them, and sometimes a few seconds after the session has gone idle. Wait briefly and list again. A file that appears in the list has finished uploading.